**So the call has ended and my events are stored. What's left to do in a Zoom Phone integration?**

Two stages remain in the lifecycle given by the phone skill of the Zoom plugin, a partner-built Claude plugin in Anthropic's knowledge-work-plugins GitHub repository. Post-call, the sixth stage, is where the app saves call notes or a disposition and, optionally, links to a recording or voicemail. Operate is the seventh and last stage, and it concerns the integration as a whole instead of a single call: the team tracks deprecations and applies updates to its endpoint and event mappings.